`agent.custom_tool_use` is the Claude Managed Agents (beta) event in which the agent requests a tool that the client runs. Its `name` identifies the tool and its `input` holds the arguments. Its `id` goes back as `custom_tool_use_id` in the `user.custom_tool_result` reply. The loop that follows dynamic workflow runs executes the tool only if `evaluated_permission` is `"allow"`. In Python, with `call_tool` written by the developer:

```python
case "agent.custom_tool_use" if event.evaluated_permission == "allow":
    result = call_tool(event.name, event.input)
```